Keeping an MCP server off every public port while still letting Claude call it is the job of MCP tunnels on Claude Platform. In the quickstart, a sample server runs in a container on the developer's own machine and becomes reachable for Claude under the URL `https://echo.<your-tunnel-domain>/mcp`. Because MCP tunnels are a research preview, they are available on request, and the form for requesting access is https://claude.com/form/mcp-tunnels.